**We run Claude's Office agents through Amazon Bedrock. Is exporting traces to our own OpenTelemetry collector an Enterprise-only thing?**

No. Custom OpenTelemetry (OTEL) collector export for Office agents works in both deployment modes, but the two modes deliver different amounts of data. Organizations on Claude.ai Enterprise, which sign in through OAuth, get the full audit trail. That includes user identity (`user.email`, `user.account_uuid` and `organization.id`), metadata about MCP servers, and records of file uploads. Direct provider deployments, meaning Amazon Bedrock, Google Vertex AI or a gateway, get the core audit trail only: prompts, tool inputs and outputs, and document URLs. Your Bedrock setup can export to your collector, just without the identity, MCP and upload data.